**Running MCP Apps in the MCP Inspector behind a reverse proxy**

When a reverse proxy sits in front of the MCP Inspector web backend, the MCP Apps features have two public addresses to configure. One is the public URL of the MCP Apps sandbox proxy, which goes in the environment variable `MCP_SANDBOX_FULL_ADDRESS`. The other is the public origin serving the documents of apps that declare `_meta.ui.domain`, which goes in `MCP_APP_ORIGIN_FULL_ADDRESS`.